**Click, type, screenshot, and the click fails**

Imagine Claude asks in one turn for a `left_click`, then `type`, then a `screenshot`, and the click returns an error. Your application must not go on to type or capture the screen. Both leftover calls still need an answer, and each gets the same fixed wording: `Not executed: an earlier computer action in this turn failed.` Had the click succeeded, the calls would have continued one after another in their original order. This is the rule for batch actions in `computer_toolset_20260801`, Claude's computer use toolset. A loop that cannot follow it yet can use the tool parameters to hold Claude to one action per turn.